**Token format and MCP server validation**

Signed JWT access tokens are what the official example servers for Model Context Protocol (MCP) authorization need. Those examples, in TypeScript, Python and C#, protect a server with a single `add` tool. Token format is therefore a point to check when choosing an authorization server. If the product issues tokens in another format, the MCP server needs a different way to validate them, such as a vendor SDK or an introspection endpoint.